**`prefix_mismatch_behavior` on Claude Opus 5.5 and Claude Sonnet 5.5**

`prefix_mismatch_behavior` decides what the Claude API does when the conversation before a replayed `thinking` block has been edited, which is a failure of the preserved-thinking prefix check. Claude Opus 5.5 and Claude Sonnet 5.5 run the same check as Claude Fable 5.1. The results were observed on 2026-09-23 for Claude Opus 5.5 and on 2026-09-29 for Claude Sonnet 5.5:

- `"error"`: the request returned a 400.
- `"drop_block"`: the block was dropped as `prefix_binding_mismatch`.
- Field unset: the response carried a `thinking_mismatch_allowed` entry.